**The "status": "running" tool result**

On Anthropic's Messages API, `"status": "running"` is the marker that an app puts on a tool result (`tool_result`) to tell Claude that a tool has not finished yet:

```
"status": "running"
```

It belongs to the async tools feature, which works with Claude Opus 4.8 and newer models. The exchange has three steps. Claude calls a tool that the developer defines, the app replies with a tool result carrying this marker, and the app then sends the final result in a later message. Claude can keep working between the two replies.